**Revenue in a report that combines CRM and accounting data**

If one report draws on both a CRM and an accounting ledger, its revenue figure is taken from the books every time. The reason is that the value on a CRM deal is a forecast. Each number in such a report should also be attributed to the system it was pulled from. Claude gets both rules from the report-builder skill, one of the skills in Anthropic's small-business plugin.